A developer building an expense-entry agent, in which Claude operates a desktop accounting app, wants the definitions of the screen-control actions reused across turns. They put a caching marker in one action's settings, and the API doesn't accept it.

On the Claude API, computer use and browser use are declared as toolset entries, whose member tools load as one definition. For that reason `cache_control`, the marker that sets a prompt cache breakpoint, isn't accepted inside a member's `configs` entry. It belongs on the toolset entry itself, as this field:

```json
"cache_control": { "type": "ephemeral" }
```

The breakpoint then lands after the toolset's definition. Placement is the same for a browser use toolset. Each marker counts toward the request's limit of four breakpoints.